Workload Identity Federation (WIF) lets an Azure workload with a managed identity reach the Claude API through a token exchange. At runtime the workload first obtains a token from Microsoft Entra ID. It then presents that token at `POST /v1/oauth/token` and receives an Anthropic access token, which authenticates its requests to Claude. Anthropic's SDKs carry out the exchange and keep refreshing the access token once they are given an identity token provider (`identity_token_provider` in Python). Where that option accepts a provider, the SDK calls it anew for each refresh.